The Livestorm plugin page in the Claude marketplace organizes its example prompts under five use cases. They are Event & Session Management, Attendee Registration, Engagement & Lead Scoring, Event Impact Analysis, and Team Management. Each heading on the Livestorm page is followed by one sample request that a user could type into Claude.